**System messages that follow tool results**

A system message sent directly after tool results is one that Claude Opus 5.6 may ignore. The recommended fix concerns how the message begins: open it with an introductory line, and place the actual instruction after that line. The advice applies to applications that call the Claude API directly and see the model passing over a system message in this position.